An office manager at a small architecture firm has a folder of mixed files: scanned contracts that can't be searched, three proposals that should be one document, and a report that needs a "draft" mark on every page. She wonders whether one set of instructions covers all of it. Anthropic's anthropics/skills repository on GitHub has one, the `pdf` skill at `skills/pdf/SKILL.md`. A skill is a folder of instructions, scripts and resources that Claude loads dynamically for specialized tasks.

The skill's description says to use it whenever a user wants to do anything with PDF files, mentions a .pdf file or asks to produce one. It lists reading or extracting text and tables, merging, splitting, rotating pages, adding watermarks, creating new PDFs, filling forms, encrypting and decrypting, extracting images, and OCR on scanned PDFs to make them searchable. Her three jobs are OCR, merging and watermarking.